Dividing total cost or total agent generation seconds by the number of passes combines quality and efficiency in a single number. The results, `cost_per_success` and `seconds_per_success`, become infinite for a configuration with no passes. Three other figures accompany them: `pass_rate` is `passes / n_examples`, `p50_latency` is the median generation seconds per task, and `cost_per_task` is the mean of `(input_tokens * price_in + output_tokens * price_out) / 1e6` at current per-model $/MTok pricing. All five are computed per cell in the eval-audit-and-sweep skill's sweep guide, which rates the per-success pair as usually the most important.